`write:plugins` is the scope that lets an Enterprise Admin API key call every `POST` and `DELETE` endpoint of the Plugins API, which is limited to Claude Enterprise organizations. With it, a key can create a plugin, create a version, change the served version and delete a plugin. It can also set and remove installation settings (who can use an organization-owned plugin), set a marketplace's default, and run marketplace validation.